**One host in an allow entry holds up the whole Claude Tag request**

Say a domain entry should allow several hosts, and the organization blocks one of them through an entry beyond the Claude Tag API's control, such as a read-only one or one in a Bundle the API can't modify. The request is refused. Leave that host out if it isn't needed; otherwise edit the block in claude.ai, turning to your Anthropic account team if the entry is missing there. This beta API, limited to Claude Enterprise organizations, returns `credential_host_restricted` for the refusal.